# Quiz: will the Claude API accept this request?

Each item describes a Messages API request whose history involves thinking blocks, the blocks in which Claude's reasoning is returned. Decide what happens, then check the key.

1. A support transcript generated with thinking turned off is continued in a request that uses adaptive thinking.
2. A developer pastes a thinking block into a `user` message as context.
3. A response had three thinking blocks in a row, and the client sends back the first and third.
4. A signed block arrived with `"thinking": ""`, and the client fills it with "(no summary)".
5. The client adds `cache_control` to a thinking block.
6. `max_tokens` cut a thinking block short, and a `user` message follows it.
7. The final item in the request is a thinking block.
8. The client is returning tool results and wonders which of this turn's blocks are needed.

## Key

1. Valid. Adaptive thinking allows assistant messages with no thinking block, including history from a model or setting that didn't think.
2. 400 error.
3. 400 error. Dropping part of a run fails, as does editing or reordering it. Outside a tool loop, earlier turns' thinking may be left out, but never a block between two that are kept.
4. The added text is ignored. The empty block was already valid because of its signature, and any `display` value can yield one. An empty block from `display: "omitted"` is not a `redacted_thinking` block.
5. 400 error.
6. Accepted.
7. 400 error.
8. All of them. Every thinking block of the turn in progress is required, including any `redacted_thinking` blocks, which hold encrypted data without text. Add the response's whole `content` to `messages`, unmodified, as one assistant message.